`invention-intake` is a skill in the ip-legal plugin, also called the IP Counsel plugin, which Anthropic publishes in the GitHub repository anthropics/claude-for-legal. A user invokes it with the command below. The skill takes an incoming invention disclosure and gives it a first-pass screen, which triages the disclosure three ways: pursue a prior-art search and patent counsel review, investigate further, or decline.

```
/ip-legal:invention-intake
```